To make Claude Fable 5.2 break a long silence partway through an agentic turn, a harness can add this text directly after the most recent tool results:

```text
The user hasn't heard from you in a while: say in a few words what you're doing, then continue.
```

Delivery depends on the platform supporting mid-conversation system messages. Where it does, the text is sent as a turn-scoped system message by setting `clear_at: "next_user_message"` and including the beta header `mid-conversation-system-clear-at-2026-08-21`.